Every workday, team lead Priya opens Claude and types the same request to review yesterday's changes, and she wants it to happen automatically Monday through Friday. A local scheduled task in Claude Code Desktop (Claude Desktop 1.1.5368 or later) starts a new session on her machine at a time she chooses, and she doesn't need a cron expression for this pattern.

Four preset schedules are available:

- **Hourly** runs every hour.
- **Daily** runs every day at the local time she picks.
- **Weekdays** works like Daily but skips Saturday and Sunday.
- **Weekly** shows a time picker and a day picker.

Priya chooses **Weekdays** and sets her morning time. A colleague who only wants a Friday check would choose **Weekly** and pick the day and time. Either task fires only while the desktop app is open and the computer is awake.